The MCP Tasks and Events Working Group does not change the Model Context Protocol's transport wire format or session model, because the Transports WG (Working Group) owns them. It does coordinate with the Transports WG on transport-specific delivery behavior. Delivery and ordering guarantees depend on what a transport is capable of, and callback semantics must be coherent across stdio, Streamable HTTP, and future transports.